`ValueError` is what the Anthropic Python SDK raises when a Claude API tool uses eager input streaming (`eager_input_streaming: True`) and its input JSON cannot be parsed at all. It comes from the stream iterator, so the guard wraps the stream. Because it fires before the `tool_use` block completes, no `tool_use_id` exists to answer, and the turn must be re-issued.

```python
while True:
    try:
        with client.messages.stream(model="claude-opus-5-6", max_tokens=64000,
                                    tools=tools, messages=messages) as stream:
            for event in stream:
                ...
            response = stream.get_final_message()
    except ValueError:
        ...  # count the failure and re-raise past a cap
        continue
    ...  # handle response
```